# Code review: a chat handler using client-side fallback in Python

This change to a chat service uses client-side fallback, the beta middleware in the Claude Python SDK that retries a refused request on another listed model.

```python
from anthropic import Anthropic, BetaRefusalFallbackMiddleware

client = Anthropic(
    middleware=[BetaRefusalFallbackMiddleware([{"model": "claude-opus-4-8"}])],
)

def reply(messages):
    return client.beta.messages.create(
        model="claude-opus-5-5", max_tokens=1024, messages=messages
    )
```

**Client setup: approved.** The list given to `BetaRefusalFallbackMiddleware` holds the fallback models, and the beta `create` call is covered with no further changes.

**Conversation state: change requested.** Nothing here records which model took over. Create one `BetaFallbackState` per conversation and use it on every request in that conversation. It remembers the model that stepped in, so later turns bypass the one that declined.

```python
from anthropic import BetaFallbackState

def reply(state, messages):
    with state:
        return client.beta.messages.create(
            model="claude-opus-5-5", max_tokens=1024, messages=messages
        )

state = BetaFallbackState()  # one for each conversation
```

**All models refuse: change requested.** Callers of `reply` shouldn't rely on an exception to detect this outcome. The middleware moves down the list until a model answers or the list is used up, and when every model declines it returns the last refusal instead of an error.

**Approach: question for the author.** Is server-side fallback, in which the API retries, available for this deployment? If so, prefer it, as it needs a single request rather than two. If the service later moves to direct HTTP calls or needs custom retry logic, the retry has to be written by hand with fallback credit.